Messages in the Anthropic API represent the conversation between a person and Claude, much like the exchange shown in a chat application. They come in two types. User messages hold the content written by humans that is sent to Claude, such as the question "What is quantum computing?". Assistant messages hold the responses that Claude has generated, such as the reply defining quantum computing. In the Anthropic Python SDK, this history is passed in the `messages` parameter of `client.messages.create()`.